**Q: "Harmlessness screens" showed up in a design review for our Claude help desk agent. I figured that meant hiding personal data. Right?**

No, removing personally identifiable information is a separate guardrail. Harmlessness screens belong to jailbreak mitigation. A jailbreak is a user exploiting a model's vulnerabilities in order to get inappropriate content out of it.

For a Claude support chatbot, Anthropic names two example methods for preventing that: harmlessness screens and input validation. Both have the same purpose, which is to stop users from exploiting model vulnerabilities to generate inappropriate content. They are examples of suitable methods rather than a complete list, and jailbreak mitigation is one of several steps for strengthening the chatbot's input and output guardrails.